**Already marked and still blank, or never marked at all**

Whether a mark exists determines the last move for a customer with no Enterprise Frontier Safeguards (EFS) status in the Claude API. If there is none and the customer proved eligible, create their user profile and mark it, taking care never to mark the profile that represents your entire application. If the mark is already there, the matter belongs with your Anthropic account team: tell them the marked customer's `programs.efs` (C# and Go: `Programs.Efs`) still comes back `null`.